# Archive or repository: choosing a marketplace validation endpoint

The Claude Plugins API has two endpoints that check whether a plugin marketplace would synchronize into claude.ai. Both require a Claude Enterprise organization. Neither is available to Claude Platform (Claude Console) organizations or to organizations with HIPAA readiness enabled.

**Where is the marketplace?** If it lives in a public GitHub repository, use Validate Plugin Marketplace Repository. If you have it as a `.zip` of the marketplace directory, use Validate Plugin Marketplace Archive (`POST /v1/organizations/plugin_marketplaces/validate_archive`).

**Do you need to know which commit was checked?** The validation report's `commit_sha` and `ref` fields mean different things in each case.

| Field | Repository | Uploaded archive |
|---|---|---|
| `commit_sha` | The commit that was read | The commit recorded in the archive's comment, as a Git host's download writes it, not verified; otherwise null |
| `ref` | The branch read by name | Null |

For a repository, `ref` is also null in two cases: when no branch is named or set and the default branch was read, and when the request was by commit SHA.

**Does the marketplace point to plugins elsewhere?** Uploading an archive does not give the check access to private code outside it. Plugin sources outside the marketplace are fetched anonymously from GitHub, so a private one is reported as not found or as needing a GitHub sign-in. A source on any other host is not fetched during validation, and the report notes that it will be checked when the marketplace actually synchronizes.

**Will alternating endpoints raise throughput?** It will not. The two validation endpoints share one limit of 10 requests per minute per organization. Each request also counts toward the 300 per minute that Plugins API `GET` requests share.